**Q: I'm new to this and want a plan on paper before I hook an AI host up over MCP. Does the MCP Connections - Automations.app plugin have something for that step?**

Yes, the skill for it is mcp-agent-connection-plan. According to the plugin's Claude marketplace listing, this skill prepares an MCP connection plan for an AI host that uses an authorized workspace connection. Three things are named as part of the plan: the supported host configuration, the grant flow, and a read-only test. Note the condition built into the description, which is that the workspace connection must be an authorized one. The skill is one of 12 MCP connection skills in the plugin, which Automations.app made.